**Q: I assume that when a container in the MongoDB cookbook's Docker sandbox goes away, the agent's files go with it. True?**

No. In the self-hosted sandbox of the MongoDB Atlas cookbook for Claude Managed Agents, every per-session container has a `/workspace` directory, which is the agent's working tree and the place where skills are downloaded. A Docker volume dedicated to that session backs the directory, and it is named `cma-ws-<session_id>`. Because the volume outlives any one container, the working tree and the skills carry over from container to container within the same session. To throw the files away, remove the volume with `docker volume rm`.